**Questions and Answers: AES, Google Cloud and the Claude Safety Auditor**

*Why did AES run Claude through Google Cloud?*
AES, a global energy company, handles sensitive data in its safety audits, and Anthropic's case study says security was paramount in the decision. Google Cloud supplied the enterprise-grade security the company needed. AES Data Scientist Dr. Marwan Sherri said the arrangement made approval to start API calls easier to obtain, since Claude was already integrated and security issues had been addressed.

*Did AES have to learn a new platform?*
It did not, because AES was already using Google Cloud. Sherri said, "We're very familiar with Google Cloud. To launch anything through Google Cloud, we need an API call integration so we can integrate the tool inside Google Cloud with the project-based configuration to solve related issues like permission levels or the service account." The familiarity sped up both development and deployment of the safety solution.

*What does the cost saving mean for AES?*
Audit expenses fell by 99%, according to the case study. That reduction lets AES allocate its resources more effectively and could potentially enable more investment in renewable energy expansion and innovation.

*How does AES see generative AI more broadly?*
Dr. Sean Otto, Senior Director of Data Science and Analytics at AES, locates the power of generative AI in process improvement. He argued that AI drives innovation in the traditionally conservative energy industry by pushing people to question traditional ways of working, and he said AES is reimagining processes that have gone unchanged for decades.